**I want Claude to pull data from an outside service we use. Should I look for a skill or an MCP connector?**

Reaching the service is a job for an MCP connector. In the Claude apps, MCP connectors are the connections that let Claude get to external services and data. Skills serve a different purpose: they're task-specific procedures that Claude loads when your request matches one.

The two can work together. Partner skills from Anthropic's partners are built to work with those partners' MCP connectors, and a plugin can package skills and connectors so that you add them as one unit.